Sensor readings from a chain of greenhouses flow into a Rust service, which should ask Claude Opus 4.6 on Amazon Bedrock for a plain-language daily summary. The developer holds a token rather than AWS keys and needs to know where it goes.

Anthropic's Rust SDK accepts a bearer token, which authenticates against the `bedrock-runtime` endpoint in place of AWS credentials, through the `.auth(...)` method of the client builder. Wrap the token in `bedrock::Auth::ApiKey` and set the region.

```rust
use anthropic::platforms::bedrock;

let client = bedrock::ClientBuilder::from_env()
    .auth(bedrock::Auth::ApiKey("your-bearer-token".into()))
    .region("us-west-2")
    // Required for models numbered 4.6 or lower
    .default_header("anthropic-version", "bedrock-2023-05-31")
    .build()?;
```

The `default_header` line is required here because `us.anthropic.claude-opus-4-6-v1` is numbered 4.6 or lower. Those models don't support API version `2026-10-21` on Bedrock, and requests that send it can return a 400 error.